# The retention period for Sealed Safety Data

Enterprise Frontier Safeguards (EFS), a beta offering from Anthropic, defines a category of data called Sealed Safety Data. It consists of prompts, responses, and model reasoning, encrypted in Anthropic's format. The data exists for automated safety monitoring, and the customer's team can't read it, even though EFS requires it to sit in a bucket in the customer's own cloud account.

Sealed Safety Data is not kept in that bucket indefinitely. It remains for a limited number of days, counted from the moment the customer sends the request that produced it. EFS calls this span of time the *retention period*.

The length of the retention period is the same on three platforms:

| Platform | Retention period for Sealed Safety Data |
| --- | --- |
| Claude Platform | Up to 28 days after the request is sent |
| Claude Platform on AWS | Up to 28 days after the request is sent |
| Claude Models on Google Cloud (Anthropic managed) | Up to 28 days after the request is sent |

Two details in that table deserve attention. First, the clock is tied to the request: the starting point is when the request was sent. Second, the figure is "up to" 28 days, which makes it a ceiling on the period and not a promise that the data will be present for all 28 days.

An organization that runs EFS workspaces on more than one of these platforms can therefore plan around a single retention figure. The retention period describes Sealed Safety Data specifically. Transcripts, the readable copies of prompts and responses, and Safety Correspondence are separate data categories under EFS.